**`COOKBOOK_MODEL` in Sentry × Claude Managed Agents**

`COOKBOOK_MODEL` was an override for the model in the old anthropics/claude-cookbooks version of the Sentry × Claude Managed Agents example. It was removed when the example moved to anthropics/claude-quickstarts. In the current version, the model is chosen by setting `model` in the agent's YAML file:

```
agents/sentry-triage/agent.yaml
```

As with other edits to the agent's YAML, re-running `./agents/setup.sh` applies the change.